**Which Claude Enterprise security feature left beta on December 9, 2026?**

Teams tracking the maturity of Claude Enterprise features saw one leave beta on December 9, 2026. The announcement applied to Claude Enterprise organizations and tied the feature to the Compliance API's coverage of security posture. The feature that lost its beta label was Security center.